`claude_code_user_settings_updated` identifies the `ClaudeCodeUserSettingsUpdated` activity in Anthropic's Compliance API, listed through `GET /v1/compliance/activities`. The activity means that a user's synced Claude Code settings were updated or deleted on Anthropic servers. It counts settings entries: `keys_written_count` for entries created or updated and `keys_deleted_count` for entries removed. The boolean `deleted_all` is true when the user's entire synced settings store was deleted in one request.